An amateur astronomy club has a chat bot with four commands, each wired by a different member to a different Claude 3-era model on the Claude API. Members recall the commands going dark one after another during early 2026, and a new maintainer wants the cause.

Each model was retired:

| Retired | Model | Full ID |
|---|---|---|
| Jan 5, 2026 | Claude Opus 3 | `claude-3-opus-20240229` |
| Feb 19, 2026 | Claude Haiku 3.5 | `claude-3-5-haiku-20241022` |
| Feb 19, 2026 | Claude Sonnet 3.7 | `claude-3-7-sonnet-20250219` |
| Apr 20, 2026 | Claude Haiku 3 | `claude-3-haiku-20240307` |

These dates also held for Claude Platform on AWS, Claude Models on Google Cloud (Anthropic managed) and Microsoft Foundry, while Amazon Bedrock and Google-managed Google Cloud set their own. The maintainer takes exact replacement IDs from `client.models.list()` in the Python SDK instead of guessing them.